**Sorry, I'm new to this. I assumed that in the Zoom plugin's iOS design the UI talks straight to the Zoom Meeting SDK. Is that how the flow goes?**

No, two stages stand between them. The reference flow in the iOS architecture guide of the Zoom plugin's Meeting SDK skill has four stages in this order:

```text
iOS UI -> Meeting Coordinator -> Backend Sign Service -> Meeting SDK
```

The iOS UI leads to a Meeting Coordinator, the coordinator leads to a Backend Sign Service, and the flow reaches the Meeting SDK last. The Zoom plugin that carries this guide is a partner-built Claude plugin in Anthropic's knowledge-work-plugins repository.